**Q: Our Slack bot started from the Claude Managed Agents quickstart and lives in one workspace. We'd now like other teams to install it in theirs. How should the bot token work then?**

The `skill.md` for the Slack × Claude Managed Agents bridge in anthropics/claude-quickstarts names two changes for a distributed app, meaning one that serves multiple Slack workspaces. First, swap the static `SLACK_BOT_TOKEN` (the `xoxb-` Bot User OAuth Token used for `chat.postMessage`) for a per-team token store keyed on the session's `metadata.slack_team`. Second, add the Slack OAuth flow. The key is already available, since the bridge sets it when it kicks off a session:

```
metadata: {slack_channel, slack_thread_ts, slack_team}
```

When Anthropic's idle webhook later arrives with only a session ID, the bridge retrieves the session and reads those keys back.